**How do I control whether Claude Code reads CLAUDE.md, AGENTS.md, or both?**

Type `/config` in a terminal session, then change **Project instructions** (available on v2.1.277 or later). It takes four values:

* `claude-md-or-agents-md` is the default. Claude reads your `CLAUDE.md` files, or your `AGENTS.md` files when no `CLAUDE.md` or `CLAUDE.local.md` is in the working directory or above it.
* `claude-md-and-agents-md` reads both kinds together.
* `claude-md` reads `CLAUDE.md` files only.
* `managed-only` loads just the managed `CLAUDE.md` and auto memory (the notes Claude writes itself) at launch, though some subdirectory and path-scoped files still load on demand.

No restart is needed. The new value takes effect with the next message you send and holds in every new session.